**Planning note: scoping a nightly inventory job on the Claude Admin API**

The job should report nightly, from CI, on how the organization is configured. This note settles which resources it reads and which credential it needs.

**Candidate resources.** The Admin API manages five groups:

1. Organization members and their roles
2. Organization invites
3. Workspaces and their members
4. API keys
5. Service accounts, federation issuers and federation rules

Group 5 decides the credential, since its endpoints accept an access token with the `org:admin` scope and nothing else.

**Credentials considered.** A Console Admin API key, recognizable by its `sk-ant-admin...` prefix, can be sent in the `x-api-key` header or the `authorization: Bearer` header. A personal key or service account key scoped to the organization has the same two header options. Neither reaches group 5, and by default neither works for sensitive actions in a Claude Console organization. The `org:admin` access token, sent as `authorization: Bearer`, is the remaining choice.

**Getting the token.** The `ant` CLI's `ant auth login` is an interactive sign-in, and the pipeline has nobody to complete it. CI and other non-interactive workloads mint the token through Workload Identity Federation (WIF), so the job will do that.

**First step of the job.** The Python SDK groups these endpoints under `client.organization`. The report opens by recording which organization it describes, using the organization info endpoint:

```python
import anthropic

client = anthropic.Anthropic()

organization = client.organization.retrieve()
print(f"{organization.name} ({organization.id})")
```

A later rewrite would start from `client.Organization` in Go or C#, `client.organization()` in Java or Rust, `$client->organization` in PHP, or `ant organization` on the command line.